At a game studio, engineers have full control of their workstations and routinely edit system files. The tools manager wants Claude Code to combine the studio-wide policy with a second policy installed on each machine, and asks whether there is any catch.

There is one. The managed setting `managedSourcesBehavior` (Claude Code v2.1.242 or later) set to `"merge"` makes every admin source contribute to the policy. Claude Code adds entries from a lower source, such as `permissions.allow` rules, to what the higher source provides. An engineer who can write to a lower source could therefore add allow rules of their own.

For that reason, `"merge"` should be set only when developers can't create or edit an MDM (device management) policy or a managed settings file on their machines. Until the studio locks those down, it should keep the default, `"first-wins"`.